# The code exchange as a small state machine

In Linked billing (Claude Platform OAuth, beta), linking starts with a pushed authorization request and ends when the operator's back end exchanges an authorization code at `https://auth.claude.com/v1/oauth/token`. Treating the exchange as a set of states makes its timeout handling easier to get right.

**State 1: sending.** The back end posts the code, the PKCE code verifier, the redirect URI and a client assertion. The assertion is a JWT from the operator's identity provider, kept in the file that `CLIENT_ASSERTION_FILE` names. It must have exactly one audience, matching the **Expected audience** on the app's **Client authentication** tab.

**State 2: timed out.** The back end can't tell whether the request arrived. It sends the same code once more, which is safe even though codes are single-use.

**State 3a: retry succeeded.** The first attempt never reached the server, and the retry came inside the code's 5-minute lifetime. The back end stores the connection ID and tokens as usual.

**State 3b: retry returned `invalid_grant`.** If the first attempt got through, this is the answer, and the retry changed nothing. The back end now checks whether the customer is linked.

| Finding | Scopes requested | Next step |
| --- | --- | --- |
| Not linked | Any | Begin again at the pushed authorization request |
| Linked | `billing:attribution` | Approve again with the same scope; this yields the same connection ID and a new access token |
| Linked | `billing:attribution offline_access` | Link the customer again: unlink, then have them link |

The two linked rows need action because the connection ID and OAuth tokens were in the lost response. A plain second approval doesn't work for the last row: that exchange returns `invalid_grant` and leaves the connection as it was.